Two needs from different departments lead to the same Anthropic product. In legal work, the need is fast answers to questions about past decisions. In marketing ops, the need is a weekly review that does its own preparation. Claude Cowork, where people delegate multi-step work to Claude, covers both, and Claude Academy has a 15-minute tutorial on each use.